**Decision Guide: Which Maven Bio Capability Fits the Question?**

Maven Bio is a Claude marketplace plugin for biopharma data. Its listing names several capabilities, and three of them answer different kinds of question.

**If you know the traits you want but not the names, use discovery by criteria.** You describe the characteristics in words. The listing offers two sample queries: "Phase 3 KRAS G12C inhibitors" and "public oncology companies with late-stage pipelines."

**If you already know which entities matter and want to follow them, use monitoring.** The connector supports proactive monitoring of opportunities. FDA actions, trial readouts and press releases are limited to the entities a given monitor tracks, and every signal comes with its source attached.

**If the question is about money, use deal benchmarking.** According to the listing, this covers public-company financials, financing rounds and BD (business development) deals, filterable by indication. An indication is the condition a drug is intended to treat.

**Whichever route you choose,** the connector offers one set of 16 tools. Seven have names beginning with get_ or list_: get_artifact, get_deals, get_financials, get_financings, get_monitors, get_recent_events and list_artifacts. Three begin with research_: research_bio_evidence, research_entity and research_landscape. Two begin with search_: search_documents and search_entities. The remaining four are aggregate_records, fetch_related, match_entity and read_document.